**Why a sandboxed command can still open `~/.npmrc`**

Files such as `~/.npmrc` and `~/.kube/config` hold credentials, yet a sandboxed shell command run by Claude can read them under default settings. The general rule is that most files readable by you on the machine running Claude Code are also readable by these commands. Only some common credential locations are hidden, on macOS, Linux, and WSL2 from v2.1.341, and not in every Claude Desktop session. This is the default read behavior of Bash sandboxing in Claude Code.